Running data exports, editing retention periods, changing sharing settings, and configuring geolocation, US-only inference, or encryption in a Claude Enterprise organization can be handed to a non-Owner whose role is set to "Custom." Their custom role needs the Privacy admin permission at Manage. With Privacy at View instead, the member still gets the Data and privacy page but can only read it: retention, export configuration, sharing, geolocation, the US-only inference setting, and encryption-key status. Neither level includes sensitivity labels, which stay with Owners and Primary Owners.